**Q: I saw TaxAct mentioned alongside Claude. Is it actually something I can add to Claude, and what's it meant to help with?**

Yes. TaxAct is a plugin listed in the Claude marketplace at claude.com/marketplace/plugins/taxact, and the listing has an "Add to Claude" link for adding it. The listing describes three jobs in one sentence: "Compare filing costs, estimate your refund, and check what documents you need." Put another way, the TaxAct plugin is presented as a way to weigh what filing will cost, get an estimate of a tax refund, and work out which documents to gather. The tagline under the TaxAct name on the listing is shorter and names two of those jobs: "Estimate your refund, and check what documents you need".